**Architecture decision record: keep the changelog agent in a cloud environment**

*Product: Claude Managed Agents (beta), used through the Claude API.*

**Context.** The agent reads a GitHub repository, runs a few scripts and drafts release notes. Its tools need a sandbox, meaning an isolated workspace such as a container in which the agent executes commands and edits files. Claude Managed Agents offers two kinds of environment, and they differ in who runs that sandbox. Anthropic runs it in a cloud environment. In a self-hosted sandbox, a program of ours called a worker would carry out the bash and file tool calls on our own infrastructure.

**Test applied.** One question settles the choice: must the tools run on infrastructure we control? For this agent the answer is no, so the default cloud environment applies. It is also the recommended start for teams that are new to the product or undecided.

**Decision.** Use a cloud environment.

**Consequences.**

- We host nothing. Each session receives a fresh, isolated Linux container on Anthropic-managed infrastructure, with common languages, databases and utilities preinstalled.
- We still pick the environment's network rules and any extra packages the scripts need.
- Anthropic handles file mounting, GitHub repository mounting and the sandbox lifecycle. All three would become our work in a self-hosted sandbox.

**Reversibility.** Model, prompt and tools are settings of the agent, not of the environment. If the tools ever have to run on our own machines, the same agent definition will work with a self-hosted sandbox without edits.